A museum archivist, Giulia, sent Claude hundreds of caption-writing requests as one job. Going through the output, she finds that some entries hold no caption and wants to understand what they hold instead.

Her job was a Message Batch in the Claude API, a group of Message creation requests sent together. Each request's processing result is a `MessageBatchResult`, and its contents depend on what happened to that request. If processing was successful, it contains a Message output. If processing failed, it contains an error response. If processing was not attempted, it contains the reason, such as cancellation or expiration.

An entry without a caption therefore still tells Giulia something. An error response means that processing failed, while a reason such as cancellation or expiration means that the request was never attempted.